Traffic to Claude in Microsoft Foundry that goes past the rate limit gets rejected, and two remedies apply. One is in code: retry failed calls and back off exponentially between tries. The other is a higher limit, and that request goes through Azure support or the Azure portal. The status that signals this situation is `429 Too Many Requests`.